**MCP tool names**

A tool name is the identifier that a Model Context Protocol (MCP) client uses when it calls one of a server's tools, for example in the `name` field passed to `callTool` in TypeScript. The MCP specification defines a format for these names, and names can be validated against it. A tool name that conforms to the specified format should not fail validation by an MCP client.